Mounted skills affect how quickly a Claude Managed Agents (beta) session gets going. A skill is a reusable set of files giving an agent domain expertise, and as more of them are mounted, the session's sandbox takes longer to start. For that reason, create each agent with just the skills its task calls for. An agent that only handles PDFs, for example, needs `pdf` and can go without `pptx`, `xlsx`, and `docx`.